**Q: I'll be the one reviewing these. What details does `proposed-detectors.md` give for each new deterministic detector?**

In the anthropics/healthcare fraud-detection skill, the propose-detectors step writes `$FRAUD_OUT_DIR/proposed-detectors.md`, and each deterministic proposal in it lists eight things:

- the id, which is the next free dNN
- the scheme name
- the SQL predicate
- the citation
- the exposure formula
- the false-positive sweep result, from running the predicate against the corpus's clean claims
- a stub `dNN-*.js` body
- why the existing detectors D1-D22 don't cover the pattern

Adjudicate-time checks, the other proposal type, appear in the same file with a different set of fields.